**Q: Our repo has a project-scoped Claude Code plugin that I don't want. If I run `/plugin uninstall`, will I remove it for my whole team?**

On version 2.1.71 or later, no. Claude Code 2.1.71, released March 7, 2026, changed how `/plugin uninstall` treats project-scoped plugins. The command began disabling them in this file:

```
.claude/settings.local.json
```

It stopped modifying this one:

```
.claude/settings.json
```

The aim was that your change doesn't affect teammates. Note that for a project-scoped plugin the result is a local disable, with `.claude/settings.json` left as it was. Check `claude --version` before running the command, because this behavior arrived in 2.1.71.